**Two updates, one slot in the message**

A build reports progress and then completes before the application's next request to the Claude API. Sending two blocks for that call is not allowed, so both texts share one block, split by a line break, and the newer update supplies the status:

```json
{
  "type": "tool_result",
  "tool_use_id": "toolu_01",
  "content": "Compile step done.\nBuild finished.",
  "status": "completed"
}
```

Async tools call for this joining whenever a call has several late outputs waiting. It applies to late outputs only. The first running result, which opened the call, stays separate from them.